A partnerships analyst named Tomás has been keeping a spreadsheet in which he guesses which organizations fit the definition in one of Anthropic's policies. He fills it in by hand and is never sure that his reading matches Anthropic's.

The Claude API holds Anthropic's own determination in an eligibility list. One version of such a list is represented by a `BetaEligibilityList` object, and it covers the organizations that Anthropic has determined meet the definition in one of its policies. The judgment is Anthropic's, which is the part that the spreadsheet lacks.

An engineer on Tomás's team reads a version with the beta Get Eligibility List endpoint, `GET /v1/user_profiles/eligibility_lists/{eligibility_list_id}`. The example response names a policy in its `policy` field, with the value `"efs_edc_20261119"`. This route is open only if Anthropic has approved their platform to call the endpoint.